**Can I invite new teammates programmatically?**

*Hi all, I'm new here. Every Monday I end up inviting new hires to our Anthropic organization by hand, and sometimes I have to take one back because of a typo in the address. Can code do this for me?*

It can, through the Admin API, which is Claude Platform's API for managing the organization itself. Invites are their own resource at `/v1/organizations/invites`. In the Python SDK, `client.beta.organization.invites` offers three methods: `create` makes an invite, `list` shows the invites, and `delete` removes one, such as the one with the typo.

```python
for invite in client.beta.organization.invites.list():
    print(invite)
```

If you prefer the terminal, the `ant` CLI equivalents are `ant beta:organization:invites create`, `ant beta:organization:invites list` and `ant beta:organization:invites delete`. Existing members are handled separately, under `client.beta.organization.users`.